Running commands in the Code tab's Terminal panel in Claude Desktop, and opening, listing or stopping the panel's tabs, are things Claude can do for Claude for Government members by default. One setting under Integrations governs them, and it stays off for as long as Shell commands is off. Release 2026.10.07.1 introduced that setting as **Terminal panel tools**.